A county library's reader assistant answers "which branch has this book?" by querying ten branch catalogs in turn. Each full catalog reply lands in the conversation, and token use is high for a one-line answer.

Programmatic tool calling on the Claude API addresses this. Claude writes code that calls the catalog tool inside a code execution container, which requires tool version `code_execution_20260120` or later, listed in the tool's `allowed_callers`.

Tokens drop in three ways. The catalog replies stay out of Claude's context, and only the code's final output enters it. Filtering, aggregating and otherwise transforming the records happens in code and consumes no model tokens. Ten calls in one code execution also carry less overhead than ten separate model turns.

As a rough scale, calling 10 tools directly takes about 10 times the tokens of calling them programmatically and returning a summary.